`anthropic::transport::mock` is the module that provides `MockHttpClient` in the Anthropic Rust SDK (beta), available with the `test-util` Cargo feature. The mock stands in for the Claude API in tests and has two jobs. It serves the responses that you queue, and it records the requests it receives so that you can check them:

```rust
let api = MockHttpClient::new();
api.push_message(Message::mock("Hi!"));

let message = api.client().messages().create(params).await?;

assert_eq!(message.text(), "Hi!");
assert_eq!(api.last_request().json()["max_tokens"], 1024);
```

The final assertion assumes that `params` was built with `.max_tokens(1024)`.